A privacy program manager has two items on his desk: the name of a statute a colleague mentioned, and several paragraphs of regulator guidance copied from an email. He wants Claude to compare each with what the company does today, and he isn't sure how to start.

In the privacy-legal plugin of Anthropic's claude-for-legal repository, the reg-gap-analysis skill accepts either form. For the statute, he passes the regulation's name:

```
/privacy-legal:reg-gap-analysis "Colorado Privacy Act"
```

For the guidance, he runs the command and pastes the text after it:

```
/privacy-legal:reg-gap-analysis
[paste guidance / reg text]
```

The skill's description also lists ordinary requests as triggers, including "does [regulation] affect us", "gap analysis for [state privacy law]" and "compliance check against [reg]". Either way, the skill diffs the regulation against current policy and practice.